**Q: Turned on `"updates"` for thinking display on Claude Fable 5 and the `thinking` field is often empty. Bug?**

That is the intended behavior. With `thinking.display` set to `"updates"`, the reasoning comes back with an empty `thinking` field, just as it does under `"omitted"`. What you do receive as text are the short progress updates the model writes between tool calls, with at most one `thinking` block before a tool call.

The value arrived in beta on September 1, 2026 as the third option for `thinking.display`, and it needs the `thinking-display-updates-2026-08-18` header. The models that write these progress updates are Claude Fable 5.1, Claude Mythos 5.1, and Claude Fable 5.